**Recording a failed fold for a later attempt**

Whoever retries a fold after a model upgrade benefits from a list of the tasks where the earlier attempt lost. That list is written when converting a subagent into a skill and tools keeps scoring below the version it was meant to replace. The accompanying recommendation to the person is to undo the change, retain the subagent, and set its verdict to `as-tool`. Step 3 of Anthropic's single-agent-loop-kit gives this advice under the outcome "Still worse".